Hyun-woo, a freelance consultant who manages websites for several restaurants, is wary of automation that he cannot steer. He wants to hand off a menu page rewrite, watch how it goes, correct it midway, and decide for himself when it goes live. The Ploy plugin in the Claude marketplace describes a working pattern that matches. Ploy is an AI marketing platform, and its listing sets out the sequence: the user starts a task, checks its progress, and gives Ploy feedback directly in the Claude conversation. The user then reviews the results and publishes site updates or growth workflows when ready. For Hyun-woo, that means the instructions, status checks and corrections all stay in one conversation, and publishing follows his review. A connected Ploy account is needed to get started.